**How to update Files API and Skills API code now that both are out of beta**

Anthropic's Files API and Skills API are stable APIs, no longer in beta. These steps cover what to revisit in an integration that was written during the beta.

1. **Find the affected requests.** Search the codebase for calls to `/v1/files` (the Files API) and `/v1/skills` (the Skills API). In Python code, also search for Files and Skills calls made through `client.beta`.

2. **Remove the beta headers.** Neither path requires beta headers anymore, so they can be deleted from these requests. The cleanup can be done gradually: according to Anthropic's changelog, a request that still includes the headers keeps working.

3. **Move Python calls off `client.beta`.** Anthropic illustrated its changelog entry with a Python diff, a before-and-after view of changed lines, that takes Files and Skills API calls off `client.beta`. The same edit applies to the Files and Skills calls located in step 1.

4. **Take note of page-based pagination.** Pagination is the return of results in portions instead of all at once. Files gained page-based pagination when the Files API left beta, so code that retrieves results about files has that option. Anthropic announced this addition for files specifically.

Steps 2 and 3 apply to both APIs, while step 4 concerns the Files API.